`permission_mode` (Python) and `permissionMode` (TypeScript) are the two spellings of the Claude Agent SDK's permission mode option. It controls whether the agent asks for approval before using tools. Six values are available: `"default"`, `"acceptEdits"`, `"plan"`, `"dontAsk"`, `"auto"` and `"bypassPermissions"`. The option is a field on `ClaudeAgentOptions` in Python and on `Options` in TypeScript.

```python
options = ClaudeAgentOptions(permission_mode="default")
```